# Questions and Answers: Subagent Names and Agent IDs in Claude Code

Claude can address a Claude Code subagent through the `SendMessage` tool by name or by agent ID. The restart answers below exclude subagents launched as agent team teammates, which have their own limitations.

**Why was a message to a familiar name refused in the middle of a conversation?**
A newer agent may have taken that name, such as a background agent re-spawned with it. `SendMessage` verifies that the name still means the agent it reached before. If it doesn't, the send is refused, and the error identifies the name's current holder so Claude can retarget.

**Can Claude still talk to the original agent?**
Yes, while that agent is running. Claude uses the agent ID that it got when spawning the agent.

**How long does the name check last?**
It applies to the current conversation, and `/clear` resets it.

**Which names outlive a restart?**
After you restart and resume the session, the names that remain are those Claude gave from the main conversation since that conversation last compacted. Older names are dropped. Before v2.1.299 none survived, and sends by name were refused even where the ID still worked.

**What should I do when a name was lost?**
Find the name inside the `agent-{agentId}.meta.json` files under `~/.claude/projects/{project}/{sessionId}/subagents/`, and pass the matching ID to Claude. A single message by ID restores the name, unless a newer agent has claimed it.

**Are subagent transcripts kept forever?**
No. Claude Code deletes them once the `cleanupPeriodDays` retention period has passed, which is 30 days by default.